**Is there a way to pull my Helium 10 numbers into Claude?**

Yes. Helium 10 is listed in the plugins section of the Claude marketplace, and the plugin gives you access to your Helium 10 data directly inside Claude. The listing names three kinds of work. You can query keyword and ASIN data, you can analyze how your campaigns perform and how profitable they are, and you can extract insights from your listings and your rank tracking. The plugin is added from its marketplace page with the "Add to Claude" button. One condition applies before you start: your Helium 10 account must be on an active Diamond plan.